Elena, a technical writer, opens the settings file of a Claude Code plugin, changes a value and saves. She returns to her running session and sees the plugin acting just as it did before. She wonders whether hand edits are allowed at all.

They are. According to the examples in the plugin-dev toolkit's plugin-settings skill, users can edit `.claude/<plugin-name>.local.md` manually, for example with vim. The change takes effect only after Claude Code is restarted, because hooks, the plugin's event-driven scripts, can't be hot-swapped. The full sequence is to edit, exit and start again:

```bash
# Edit settings
vim .claude/my-plugin.local.md

# Changes take effect after restart
exit  # Exit Claude Code
claude  # Restart
```

Elena had completed only the first step. She runs `exit` to leave Claude Code and then `claude` to restart it with the edited settings.